`managed-agents-2026-04-01` is the beta header required for outcomes in Claude Managed Agents, the feature that lets a session iterate until a grader accepts its work against a rubric. The same header is also needed when listing an outcome's output files by session through the Files API. In the Python SDK, that list call goes through the `beta` namespace and passes the header explicitly, where `client` is the API client and `session` is the Managed Agents session:

```python
files = client.beta.files.list(scope_id=session.id, betas=["managed-agents-2026-04-01"])
```